Stripped or dropped thinking blocks add nothing to a Claude API bill. A thinking block holds Claude's reasoning from a turn, and an earlier one is billed as input only while it stays in the context. When the API strips or drops such a block, that block isn't billed. Models differ in which earlier blocks they keep, so the input cost of past reasoning depends on the model in use.